**Three uses for top-level `search_result` blocks**

Top-level `search_result` blocks are citable results that you place straight into a user message of the Claude Messages API, with no tool call involved. They suit three situations. The first is pre-fetched content, where your application already holds the results. The second is batch processing, where multiple search results are handled at once. The third is testing, where known content lets you check citation behavior. Managed Agents does not support this placement and accepts search results only in tool results.